**I'm writing a client for the Claude Compliance API's Organizations endpoints, and the organization path parameter doesn't seem to have the same name everywhere. Is that so, or am I misreading?**

You are reading it correctly: two names are used. The users, user preferences (in beta) and roles endpoints identify the organization with `{org_uuid}`:

```
GET /v1/compliance/organizations/{org_uuid}/users
GET /v1/compliance/organizations/{org_uuid}/user_preferences
GET /v1/compliance/organizations/{org_uuid}/roles
GET /v1/compliance/organizations/{org_uuid}/roles/{role_id}
GET /v1/compliance/organizations/{org_uuid}/roles/{role_id}/permissions
```

The settings and security posture endpoints use `{organization_id}` instead:

```
GET /v1/compliance/organizations/{organization_id}/settings
GET /v1/compliance/organizations/{organization_id}/security_posture
```

In each case the parameter comes directly after `/v1/compliance/organizations/` and identifies the organization. If your client fills URL templates by parameter name, it needs to handle both `org_uuid` and `organization_id`.